# Symptoms after switching `multiagent.type`: causes and fixes

These entries cover Claude Managed Agents (beta, header `managed-agents-2026-04-01`) when an agent's `multiagent` block is changed from `coordinator` to `multiagent_20261001`. An advisor is a model that the primary thread consults, and subagents are agents that it delegates tasks to.

**The update returns a 400 error.** Check whether the request disables `subagents.inline_agents` while listing no agents. That combination is rejected. For an agent that has an advisor and should not delegate, disable `subagents` as a whole. This block also keeps workflow runs off:

```json
{
  "multiagent": {
    "type": "multiagent_20261001",
    "subagents": { "type": "disabled" },
    "workflows": { "type": "disabled" },
    "advisor": { "type": "enabled", "model": "claude-opus-5-6" }
  }
}
```

**The agent starts workflow runs or defines its own subagents.** The moving update left out `workflows` or `subagents.inline_agents`, and each is enabled by default. Setting one to `{"type": "disabled"}` in the moving update keeps it off.

**The listed subagents are gone, or the advisor is no longer consulted.** A move swaps out the entire `multiagent` block, and omitted settings fall back to defaults. The default for `subagents.predefined_agents` is an empty list, and the default for `advisor` is disabled. Both have to be resent during the move. Stored values carry over only in later updates, after the agent has the new type.

**The new type is not accepted on Amazon Bedrock.** There, `coordinator` is the only type that the block takes, and advisor models are not available. Multiagent orchestration is also offered, in beta on every model, through the Claude API, Claude Platform on AWS and Claude Models on Google Cloud (Anthropic managed); the `coordinator`-only restriction is specific to Bedrock.